**I'm curious about the backstory. What groundwork did Cox Communications have in place that let it take up AI early?**

President Mark Greatrex described two stages in Anthropic's June 25, 2026 Q&A. When he arrived at Cox Communications as chief marketing and sales officer, the company had a big focus on data, on marketing and sales science, and on ROI (return on investment). Cox then applied machine learning in three areas: network management, real-time decisioning for revenue growth, and retention. By Greatrex's account, that work built the capability to embrace AI early, and Cox went on to create its Center of Excellence for AI in 2024.